A backend developer has been adding a sentence to every tool description on her Model Context Protocol (MCP) server to say which schema version the inputs follow. JSON Schema has a field for this, and MCP accepts it. Under SEP-1613, created on 2025-10-06, a schema embedded in an MCP message MAY carry an explicit `$schema` field that declares its dialect, including one other than the 2020-12 default. The SEP illustrates the form like this:

```json
{
  "$schema": "https://json-schema.org/draft/2020-12/schema",
  "type": "object",
  "properties": {
    "name": { "type": "string" }
  }
}
```

This example names 2020-12 itself; to declare another dialect, she puts that dialect's identifier in `$schema`. She can then delete the sentences from her descriptions. Since SEP-1613 is preserved as a historical record, the current MCP specification governs present behavior.